Claude Tag handles credentials for channel connections in a set way. When an admin adds a connection to a channel's profile, the credential is stored independently and mapped to that channel's identity, the one under which Claude works there. It is then injected at the network boundary at request time. Outbound traffic to any host that an admin hasn't allowed is blocked outright.